**I have `Read(./.env)` in my Claude Code deny list, so nothing Claude runs can see that file, right?**

Not quite. Read and Edit rules in `permissions.deny` cover Claude's built-in file tools and some Bash commands, `cat .env` being one of them. They don't cover every route to the file. A script that opens files by itself can still get to `.env`, and so can a command that reads files without naming them, such as `grep -r pattern .` run over the folder. Those commands are stopped only if the sandbox blocks them. If you want the restriction enforced by the operating system and not just by Claude Code's rule matching, turn on the sandbox.